The `ExpiresInSeconds` parameter decides when a file uploaded to the Claude Files API expires. It belongs to `anthropic.FileUploadParams` in the Claude API Go SDK (1.65.0 or later, no beta header). The value is a whole number of seconds, counted from the upload, with a floor of 3,600 (1 hour) and a ceiling of 7,776,000 (90 days). It can't be changed afterward, and it is not a guaranteed-deletion control.

```go
meta, err := client.Files.Upload(ctx, anthropic.FileUploadParams{
    File:             anthropic.File(f, "notes.txt", "text/plain"),
    ExpiresInSeconds: anthropic.Int(3600),
})
```